**Q: We're cleaning up an older Zoom Virtual Agent integration, and I've been arguing in review that we shouldn't support the old keys everywhere by default, only where something still depends on them. Does the Zoom plugin's guidance back me up?**

It does. The virtual-agent skill in the partner-built Zoom plugin for Claude puts it this way in its stability strategy: "Keep fallback path for legacy keys only where backward compatibility is required." A fallback path here is code that still handles a legacy key, and the skill makes it conditional. Where backward compatibility is required, keep the fallback. Where it is not required, the recommendation gives no grounds for keeping one. The same strategy also recommends wrapping SDK calls behind readiness gates and centralizing bridge constants so that command or event renames are isolated.